February 10, 2027 is the date through which docs, whiteboards and other artifacts that Claude creates on a video call are free. Notes, transcripts and in-call answers follow a different term: Team and Enterprise plans get them free for the length of the beta, except that an answer drawing on a connected tool counts toward plan usage. Anthropic announced these terms for Claude Meetings on November 12, 2026.